Anthropic's Python orchestration mode example for the Claude API is a single file that fans work out to parallel subagents. It runs `claude-opus-5-6` at `xhigh` effort, with a 600-second request timeout and a 60-second bash timeout. With the `DOC_TEST_MODE` test switch unset, the main loop gets 30 turns and each subagent gets 15.

```python
MODEL = "claude-opus-5-6"
EFFORT = "xhigh"
REQUEST_TIMEOUT_SECONDS = 600
BASH_TIMEOUT_SECONDS = 60
TOOL_RESULT_MAX_CHARS = 8000
MAX_SUBAGENT_TURNS = 1 if DOC_TEST_MODE else 15
MAX_MAIN_TURNS = 1 if DOC_TEST_MODE else 30
```